**Session directories under `/mnt/session`**

`/mnt/session/uploads` holds the files that you attach as session resources on a self-hosted Claude Managed Agents server, and they are read-only there. `/mnt/session/outputs` works in the other direction: clients can download whatever the agent writes beneath it, and the server informs the agent that the directory exists. Both rely on the Files API (preview) and on sandbox copying, which Kubernetes deployments enable as a separate step.